**The `files[]` form part in Create Plugin Version**

`files[]` is the name of each form part that carries a file in a Create Plugin Version request to the Claude API (`POST /v1/organizations/plugins/{plugin_id}/versions`). The body is `multipart/form-data`, and cURL attaches each file with `-F`:

```bash
-H 'Content-Type: multipart/form-data' \
-F 'files[]=@/path/to/file'
```

The brackets matter, because a part named plain `files` is not read. The uploaded files must include the manifest, `.claude-plugin/plugin.json`. This endpoint is part of the Plugins API for Claude Enterprise organizations, which excludes Claude Platform (Claude Console) organizations and organizations with HIPAA readiness enabled.